Two stalled requests puzzled a support technician at a university: one hung far longer than the other before failing, though both laptops ran Claude Desktop on 3P with identical gateway settings.

Keep-alive pings can explain such a gap. The key `inferenceStreamIdleTimeoutSec` (Gateway provider only, 300 to 1,800 seconds, default 300, since version 1.44121.1) behaves differently depending on what the gateway sends:

- While pings arrive, as SSE `ping` events or `:` comment lines, a session waits at least about five minutes and then the configured number of seconds more.
- With no pings, each attempt fails a minute or so after the configured number of seconds of silence.
- An attempt that gets no response headers fails after 15 minutes at most.

The technician should check whether each stream carried pings. On the Code tab, 16 minutes of silence also ends the session.